To get logs and crash dumps out of an application built on Zoom's Windows Meeting SDK, two flags are switched on in the initialization parameters. Log output is written to `C:\Users\[username]\AppData\Roaming\Zoom\logs\`, also expressed as `%APPDATA%\Zoom\logs\`. According to the Zoom plugin in anthropics/knowledge-work-plugins, the flags belong to `InitParam`: crash dumps are controlled by `enableGenerateDump` and logging by `enableLogByDefault`.

```cpp
InitParam initParam;
initParam.enableLogByDefault = true;
initParam.enableGenerateDump = true;
```